`search_oreilly_content` is the single tool shown on the O'Reilly plugin's page in the Claude marketplace. That plugin connects Claude to O'Reilly's catalog of technical and professional skills development resources. Under the heading "Tools," the listing gives this one name and no others:

```
search_oreilly_content
```